# Decision guide: which Anthropic Ruby SDK call fits the job?

The Anthropic Ruby SDK offers several ways to get a response from the Claude API. The snippets share this setup:

```ruby
anthropic = Anthropic::Client.new
params = {
  max_tokens: 1024,
  messages: [{role: "user", content: "Hello, Claude"}],
  model: :"claude-opus-5-6" # or Anthropic::Model::CLAUDE_OPUS_5_6
}
```

**One finished message:** choose `messages.create`, then select the content blocks whose type is the symbol `:text`.

```ruby
message = anthropic.messages.create(**params)
message.content.each { |block| puts block.text if block.type == :text }
```

**Events as they arrive:** choose `messages.stream`, which delivers the response over Server-Sent Events (SSE). Iterating the stream yields events, each with a `type`.

```ruby
anthropic.messages.stream(**params).each { |message| puts(message.type) }
```

**Only the streamed text:** the same method exposes helpers, among them accumulation and SDK-specific events. The `text` helper iterates over the text.

```ruby
anthropic.messages.stream(**params).text.each { |text| print(text) }
```

**Ruby code run as a tool:** choose the tool runner, `anthropic.beta.messages.tool_runner`, which sits in the `beta` namespace and manages the tool execution loop automatically. Each tool needs an `Anthropic::BaseModel` subclass for its inputs and an `Anthropic::BaseTool` subclass that declares `input_schema` and implements `call`.

```ruby
class AddInput < Anthropic::BaseModel
  required :lhs, Float
  required :rhs, Float
end

class Add < Anthropic::BaseTool
  input_schema AddInput

  def call(expr)
    expr.lhs + expr.rhs
  end
end

anthropic.beta.messages.tool_runner(**params, tools: [Add.new])
  .each_message { |message| puts message.content }
```

A field with a fixed set of values is declared like `required :operator, Anthropic::InputSchema::EnumOf[:+, :-, :*, :/]`.